A warehouse-automation agent parses Claude's tool arguments as soon as each streamed block ends. The team has enabled Resumable Messages, a beta feature of the Claude Messages API, and needs to know whether a finished block is always safe to act on.

It is not always safe. In a stream, a content block is one piece of the response, and `content_block_stop` is the event that ends it. When the request enables Resumable Messages, that event can have `incomplete: true`. A block marked this way isn't part of the final `content` of the Message.

The agent's handler should check for `incomplete: true` on each `content_block_stop` event. For a marked block, it should not parse the tool input, and it should not wait for a thinking signature.